Dog show organizers use an app with three helpers: a breed-standard researcher on an Opus model, a schedule assistant on a Sonnet model and a quick venue bot on a Haiku model. The developer wants all three to check current event notices online and needs the exact model IDs that qualify.

The web search tool is supported on these Opus models: `claude-opus-5-6`, `claude-opus-5-5`, `claude-opus-5`, `claude-opus-4-8`, `claude-opus-4-7`, `claude-opus-4-6` and `claude-opus-4-5-20251101`. The supported Sonnet models are `claude-sonnet-5-6`, `claude-sonnet-5-5`, `claude-sonnet-5` and `claude-sonnet-4-6`. For Haiku, they are `claude-haiku-5-5` and `claude-haiku-4-5-20251001`.

Support for web search is not the same as support for dynamic filtering, the code-based trimming of results in `web_search_20260209` and later, which is available with Claude 4.6 and later models and Claude Mythos Preview. The basic entry for a Messages API request's `tools` is `{"type": "web_search_20250305", "name": "web_search"}`.